`$message->usage` holds the token usage of a streamed Claude API response once the Anthropic PHP SDK's `MessageAccumulator` has built the final message from the stream's events. Its `outputTokens` property is the output token count. Here `$accumulator` has already received every event through `accumulate($event)`, and the completeness check comes before the message is read.

```php
if (!$accumulator->isComplete()) {
    throw new RuntimeException('The stream ended early');
}

$message = $accumulator->message();
echo $message->usage->outputTokens, "\n";
```